Tomás, a hobbyist building a home weather station in C, has just added a C and C++ helper to Claude Code. He searches for a command or switch to start it and finds none, and he is unsure whether he missed a step.

With the Clangd LSP plugin there is no separate start step. Once the plugin is installed, its language server, clangd, activates automatically when C or C++ files are opened. Opening one of his .c or .h files is what triggers it.

One condition applies: the plugin requires clangd itself to be installed on the system. If Tomás has not done that yet, he runs the command for his platform, which on Ubuntu or Debian is:

```
apt install clangd
```